# Worked example: PR Steward and a failing unit test

Suppose you change the function `parse_date` and open a GitHub pull request in a repository where PR Steward, the Claude Code agent for pull requests, starts by itself. It adds the `claude-pr-steward-watching` label, which marks the pull request as watched.

**The check fails.** The `unit-tests` check fails on `test_parse_date`. Under its default instructions, which describe what it aims to do, PR Steward fixes and pushes when a failure lies in code that the pull request touches, and this one does. It adds `claude-pr-steward-is-working` and posts something like:

```text
The unit-tests check failed on test_parse_date. I'll find the cause and push a fix.

– Claude PR steward · Settings
```

The default for a flaky check is different. If the job had failed before any test ran, or had passed earlier on the same commit, PR Steward would re-run the failed job a single time.

**The push may come later.** PR Steward can hold a fix back for a while, for instance until other running checks finish. When it does, a comment tells you.

**The fix lands.** Commit `a1b2c3d` appears on your branch, and a follow-up progress comment explains that `parse_date` now accepts a date with no time zone. That comment also names the commit to revert if you want the change undone. Had you muted PR Steward's comments, you would locate the fix in the pull request's commit list.

**The work ends.** PR Steward removes `claude-pr-steward-is-working` and keeps watching the pull request.